How does a Claude Platform team get Safety Cases from the Enterprise Frontier Safeguards beta when its workspace has no bucket for them? It gets them only if its organization has access to the Safety Cases API, and otherwise it doesn't receive them. The bucket in question is the one chosen under **Safety Case and Transcript storage**, which also receives Transcripts, the readable prompt and response copies. When Anthropic isn't copying either kind of data to your storage, the wording for that state is **Not copied to your storage**.